**Reviewing an integration: look beyond the model ID**

A maintenance review of Claude API code should cover the fields each request sends as well as the model it names. From time to time, a request field ceases to apply to current Claude models, and Anthropic then marks it as on its way out. This is called an API parameter deprecation. Once it happens, a new model can reject the field, or a new API version can drop it for all models.